# Five misconceptions about extra pages in Claude API eval work

The eval tooling in the `claude-api` skill produces `report.html` through a builder and keeps a run's files in a flow directory such as `.claude/hillclimb/<flow>/`. Custom pages, written when a user needs something that report lacks, attract some recurring wrong assumptions.

**"My page can replace the report by taking its name."** The name `report.html` is never used for a custom page. The page gets a name of its own, sits in the flow directory as one self-contained `.html` file, and has its build script beside it.

**"The page has to wait until a run creates the flow directory."** An inputs review, where the user inspects eval inputs, may come first. In that case the directory is created to hold it.

**"Each round deserves a fresh file."** One file serves the whole run. It is regenerated in place after each step or round finishes, and an unfinished round carries the label `N/M cases`.

**"Long inputs should be trimmed to keep the review readable."** Long content starts collapsed, but on an inputs review page nothing is dropped or shortened. Every input appears in full with its id and tags. The page also prints the question the user is answering and explains that the answer is given in chat, by case id.

**"Self-contained still allows a charting script from a CDN."** It does not. Scripts, fonts and images from CDNs are all excluded, and the page fetches nothing from the network. With its `Content-Security-Policy` meta tag in place, it opens straight from `file://`, and the eval data stays on the machine.